# Test checklist for an application that runs Claude's text editor tool

Because the text editor tool on the Claude API executes in your environment, the code that answers Claude's calls is yours to verify. These checks apply to a handler in any language.

**Routing**

1. The handler picks out `tool_use` content blocks whose `name` is `str_replace_based_edit_tool`.
2. It reads `command` and `path` from the block's `input` object, alongside any command-specific parameters.
3. It has a branch for each supported command: `view`, `str_replace`, `create` and `insert`.

**The `view` command**

4. Given a file path and no `view_range`, it returns the entire file.
5. Given a directory path, it returns a listing of the directory's contents.
6. It treats `view_range` as optional, since a `view` input may contain only `command` and `path`.
7. It reads `view_range` as two integers, start line then end line, with 1 as the file's first line. A handler that counts from 0 returns the wrong lines.
8. It reads an end value of -1 as the end of the file, so `[10, -1]` runs from line 10 to the last line.
9. It applies `view_range` to files only, because the parameter has no role for directories.

**The follow-up request**

10. The messages include the original user message and Claude's assistant turn with both its text and `tool_use` blocks.
11. A new `user` message follows, holding a block of this shape:

```json
{
  "type": "tool_result",
  "tool_use_id": "toolu_01A09q90qw90lq917835lq9",
  "content": "1: def is_prime(n):"
}
```

12. The `tool_use_id` equals the `id` of the `tool_use` block it answers, and `content` holds what the application read.
13. The request carries the same `tools` definition as before.